"What we'll do" is the scope part of the fallback proposal structure in the proposal-builder skill of Anthropic's Small Business plugin. The skill asks for specifics: quantities, equipment, locations, and sequence where it matters. The test is whether a stranger could tell from the text that the work was completed. By the skill's illustration, "Upgrade the HVAC system" is not scope, while "Replace five rooftop units with Carrier 48TC, reconnect existing ductwork and electrical, haul away old units" is.